**Why a new connector has a different name than the one you typed**

A connector added from the Claude Code terminal can end up with a name you didn't choose. That happens when the server's address matches a verified listing in the Anthropic Directory: you click Connect on claude.ai, and the listing supplies the name. The name argument passed to `claude mcp add --web <name> <url>` is not used for the connector in that case. This describes Pro, Max, and Ultra plans (v2.1.330+); on Team or Enterprise, a different set of steps covers the claude.ai part.